List Workspace Rate Limits is a beta organization endpoint of the Claude API, called as `GET /v1/organizations/workspaces/{workspace_id}/rate_limits`. It reports the rate limits of a single workspace. The workspace is chosen through the one path parameter, `workspace_id`, a string holding the ID of the workspace. The response groups the limits by rate-limit group, and unless told otherwise it includes only the limits that the workspace overrides.